**Getting something runnable into the customer's hands**

A customer on Google Cloud Storage runs a Terraform file with two `terraform` commands that carry their user profile ID. A customer on Amazon S3 runs a setup file with its own commands. You fetch these materials and pass them on after registering the bucket for Enterprise Frontier Safeguards (EFS) on Claude Platform. Even if the registration went through the Admin API, the place to get them is the Claude Console.